**Which agreement covered a company's use of the Claude Science desktop app**

An office manager at a small materials startup keeps a spreadsheet of the software that staff have used, with a link to each vendor's agreement. One row is blank: the research app that the engineers ran on the company's Team plan.

For Team and Enterprise users, use of the Claude Science desktop app was subject to Anthropic's Commercial Terms, found at https://www.anthropic.com/legal/commercial-terms. The plan decided which agreement applied. Pro and Max users were under the Consumer Terms of Service instead, so that link would be the wrong one for her row.

She can also mark the row as closed. The standalone app has shut down and Claude Science is now in Claude. Access ended on December 16, 2026, and on January 8, 2027 for Enterprise.